**Which boundary limits reuse of account-bound thinking**

Under preserved thinking, some Claude models, such as Claude Sonnet 5.5 and Claude Haiku 5.5, produce thinking blocks that the API drops outside the originating account or a linked one. The boundary varies by platform. A Google Cloud project is the boundary on Claude Models on Google Cloud (Google managed). An AWS account is the boundary on Amazon Bedrock. The organization plays that role on four platforms: Microsoft Foundry, Claude Models on Google Cloud (Anthropic managed), Claude Platform on AWS, and the Claude API.